It is 35 degrees inside a greenhouse and the roof vents are still shut, although the grower's dashboard shows a green tick beside "open vents". The developer wrote the vent function herself, offered it to the agent, and draws the tick whenever the permission check passes.

In Claude Managed Agents, a function like this is a custom tool, which the application runs rather than Anthropic. The agent only emits an `agent.custom_tool_use` event. When that event has `evaluated_permission: "allow"`, the call is cleared and belongs to the application to carry out; nothing has executed yet.

The handler should read `evaluated_permission`, run the vent function if the call is allowed, send back a `user.custom_tool_result` event, and draw the tick after that. The tick logic would suit a built-in tool's `agent.tool_use` event, where `"allow"` does mean that the call ran.